To put AI agents into production, Anthropic points teams to a combination of three things. The first is what it calls the frontier performance of its Claude models, stated for Claude in general with no specific version named. The second is MCP (Model Context Protocol) support, and the third is the platform Google Cloud provides, which Anthropic describes as comprehensive. Teams get the three together in Claude on Google Cloud.